Lorenzo runs a shipping-updates MCP server and wants receivers to be able to check each webhook against keys he publishes. He needs to know where the keys belong and how to confirm a client picks them up.

A server using the Events extension can sign each delivery with ed25519, producing a `v1a,` signature, and publish the public keys in its Server Card under:

```
extensionsInfo["io.modelcontextprotocol/events"].webhooks
```

To check, he opens the Events tab of the MCP Inspector web client on a modern-era connection and chooses **Use the Inspector's receiver**. The subscribe form shows the keys by `kid`, and any egress IP ranges, when the card is trusted. Trusted means the card came over HTTPS from the remote URL's own origin with no cross-origin redirect. Otherwise the form says why the keys aren't used.